**We're porting a Python service that creates Claude Managed Agents sessions to Java and C#. Do the parameter names carry over as they are?**

Not all of them do. Field names for creating a session in Claude Managed Agents (beta) differ by SDK, and two matter right away. The first is `initial_events`, the optional array of events sent to the session at creation. The second is `agent`, which identifies the agent the session runs.

| Python name | Java, PHP | C#, Go |
| --- | --- | --- |
| `initial_events` | `initialEvents` | `InitialEvents` |
| `agent` | `agent` | `Agent` |

For your port, the Java code uses `initialEvents`, and the C# code uses `InitialEvents` and `Agent`. PHP follows the Java spelling of these two fields, and Go follows the C# spelling.